**The Entra `groups` claim and the Claude in Office bootstrap server**

The `groups` claim is the part of an Entra ID token from which the Claude in Office Python bootstrap reference server reads group membership. It is not in Entra tokens by default. The server's README, in Anthropic's anthropics/financial-services repository, says to enable it for your app under *App registration → Token configuration → Add groups claim*.